"All ordinary turns have no details" is a true statement about Claude Managed Agents, while "all turns with no details are ordinary" is false. A turn that a safety classifier refused may arrive with the same `null` as a turn that ran normally. A monitoring rule that files each `null` under success would miscount those refusals, so it should also look for `"refusal"` in `stop_reason.type`. The field behind this asymmetry is `stop_details` on the `session.status_idle` event, part of the beta refusal support on the Claude API and Claude Platform on AWS.